**Building records with per-value sources from Claude**

Filling a database row from an invoice, with a supporting passage for every column, cannot be done through structured outputs in the Claude API, since enabling citations alongside that feature returns a 400 error. The structure is built in application code instead. Citations are enabled on the invoice's `document` block, and the prompt lists the wanted fields, such as `vendor` and `total`. It tells Claude to cite the document on each line and to put only the value after the colon, without explanation or quotation. Code parses the reply, which was requested as one line per field in the form "field: value".